# Restricting same-named servers across plugins

Suppose two plugins in Claude Desktop on 3P each declare a remote MCP server called `crm`. A restriction that an administrator sets for that name reaches both, because the tool permissions `"ask"` and `"blocked"` cover any plugin's server of the given name. These two values can also come from a regular entry in `managedMcpServers`, as long as its name or URL matches the plugin's server.